**I curled the node from inside the Agent Proxy container and got a certificate error. So the block works?**

It means the opposite: a certificate error shows that the connection gets through. To test a blocked host from the container of the Claude Code self-hosted Agent Proxy, run `curl` with these options against an open HTTPS port, such as `10250` on the node:

```bash
curl --noproxy '*' --connect-timeout 5 https://<node-address>:10250
```

With a working NetworkPolicy, the container can't connect to any address of its own node. Since yours connected, fix the policy and apply it again. Some Kubernetes network plugins still let a pod reach its own node, so if the node's address answers, check the plugin's settings too.